# Briefing: unattended and scripted runs in Claude Code 2.1.309 and 2.1.310

**Audience:** people who run Claude Code, Anthropic's agentic coding tool, with nobody present to answer prompts.

**Action needed for scripts.** Version 2.1.309 changed `claude ultrareview` to require workspace trust. On a terminal the command asks for it, and anywhere else it refuses. A script can pass `--trust-workspace` or set `CLAUDE_CODE_DISABLE_ULTRAREVIEW_TRUST_CHECK=1`. The flag takes no value, so a PR number or base branch belongs before it:

```bash
claude ultrareview main --trust-workspace
```

Here `main` stands for the base branch.

**Dangerous deletions.** In the Desktop app and VS Code, bypass permissions mode had a prompt for dangerous `rm` and `rmdir` commands. Release 2.1.309 changed it to deny the command at once and give a rewrite hint, so that unattended sessions keep going.

**Unanswered MCP elicitations.** An MCP server's elicitation waits for an answer, and in a non-interactive session a tool call can time out while it is still unanswered. As of 2.1.310, the error for that timeout tells Claude that no answer came and not to repeat the call.

**Moves between runners.** A session on a self-hosted runner can move to a new runner with a tool call interrupted. After the 2.1.309 improvement, Claude sees the interrupted call, marked as outcome unknown.